**The date in the type name is not the date in the header**

A developer writing `"type": "multiagent_20261001"` in the `multiagent` field of a Claude Managed Agents agent may look for a beta header with a matching date. The header required for that type outside Amazon Bedrock carries a different one: `managed-agents-2026-04-01`. Calls under `client.beta.agents` and `client.beta.sessions` in the SDK already send it. A rejection of the type should be reported to the user as an error rather than answered by changing beta headers. On Bedrock only the `coordinator` type works.